The first processed `user.tool_confirmation` fixes a call's decision in the Claude Managed Agents (beta) TypeScript reference custom tool loop, and later confirmations are ignored, whoever sent them:

```typescript
case "user.tool_confirmation":
  if (!states.has(event.tool_use_id)) states.set(event.tool_use_id, event.result);
  break;
```

Because the sender is not checked, a script that can use an API key, a Claude API access token or a self-hosted worker's cloud credentials can approve its own call. Keep those credentials away from the script. Failing that, record the user's answer before sending it and run an `ask` call only if the record allows it.